Perplexity had offered Claude models to power its users' searches since its launch, according to Anthropic's customer story about the conversational answer engine. The same account said that as new Claude models came to market, Perplexity quickly updated its AI workflows to integrate them. Claude 3.5 Sonnet was named as one of the latest models that Perplexity integrated in this way.